Careful prompting matters most when the desktop job given to Claude is complex. A supported model such as Claude Sonnet 5 might choose the wrong tool, hallucinate during that choice, or try to solve the problem with an action nobody expected. Working in a niche application, or juggling several applications together, might reduce reliability further. These are the tool selection limits of the computer use tool, Claude's feature for screenshot, mouse, and keyboard control.